Both `safeguards_storage` and `transcripts_storage` appear in the Admin API call that creates an Enterprise Frontier Safeguards (EFS) workspace for a customer-held bucket on Claude Platform. Each takes the single bucket that the platform company registered for the customer, whether it lives in Amazon S3 or Google Cloud Storage. The call needs a credential that can attach storage. During the beta, talk to your Anthropic account team before attaching a customer's bucket, because the attach can affect whether Transcripts and Safety Cases arrive in your organization's buckets, your own included.